Writing `@claude` in a GitHub comment is the default way to call Claude into a pull request or issue, because that string is the default trigger phrase. Assigning an issue to a specific user is the other signal that starts a run. Listening for these two triggers is the first step performed by Claude Code Action, found in the anthropics/claude-code-action repository.